**I'm looking for "Enable Claude Tag" on the Slack page of the admin settings and it isn't there. Did it get removed?**

It's there under a different label. The Enable Claude Tag setting turns Claude on or off in a scope, meaning a channel, a workspace, or your whole organization. On the **Slack** page, which covers the whole organization, the switch reads **Respond in all channels** or **Respond in channels** instead. You'll find that page at `claude.ai/admin-settings/claude-tag`, on the **Channels** tab under **Claude's access**, alongside the pages for each individual scope. If you only want to switch Claude off in one channel, use that channel's own page instead of the organization-wide switch.